**Default of the `thinking` field: Opus 5 compared with Opus 4.8 and 4.7**

`thinking` has a default in the Claude Messages API, and that default flipped with Claude Opus 5.

| Model | Result when `thinking` is absent |
| --- | --- |
| Claude Opus 4.7 | No thinking |
| Claude Opus 4.8 | No thinking |
| Claude Opus 5 | Adaptive thinking |

On Opus 5, writing `"thinking": {"type": "adaptive"}` and leaving the field out produce equivalent requests. On Opus 4.7 and 4.8, thinking has to be requested for it to run.